**We use Claude Platform on AWS. Can I cancel a Message Batch by hitting api.anthropic.com with a bearer token like the usual snippets?**

On Claude Platform on AWS the cancel request looks different: it goes to a regional `aws-external-anthropic` host and is signed with AWS SigV4 using your AWS credentials.

```bash
curl https://aws-external-anthropic.$AWS_REGION.api.aws/v1/messages/batches/$MESSAGE_BATCH_ID/cancel \
    -X POST \
    -H 'anthropic-version: 2026-10-21' \
    --aws-sigv4 "aws:amz:$AWS_REGION:aws-external-anthropic" \
    --user "$AWS_ACCESS_KEY_ID:$AWS_SECRET_ACCESS_KEY" \
    -H "x-amz-security-token: $AWS_SESSION_TOKEN" \
    -H "anthropic-workspace-id: $ANTHROPIC_AWS_WORKSPACE_ID"
```

The region appears in both the hostname and the `--aws-sigv4` value. Your access key ID and secret go in `--user`, the session token in `x-amz-security-token`, and the workspace ID in the `anthropic-workspace-id` header. The path, `/v1/messages/batches/$MESSAGE_BATCH_ID/cancel`, matches the one used on `api.anthropic.com`.